**Writing the Linux file from scratch**

Jonas provisions Linux desktops for a translation agency and generates config files from templates. For Claude Desktop on third-party (3P) he wrapped everything in a `settings` object and grouped the gateway values beneath it, as he does for other tools.

A hand-written `/etc/claude-desktop/managed-settings.json`, the managed source on Linux, takes a flat layout. Keys go at the top level, named exactly as in the configuration reference, with no wrapper object and no nesting:

```json
{
  "inferenceProvider": "gateway",
  "inferenceGatewayBaseUrl": "https://gateway.example.com",
  "inferenceGatewayApiKey": "sk-example",
  "inferenceCustomHeaders": { "X-Tenant-Id": "acme" }
}
```

The braces after `inferenceCustomHeaders` are that key's own value, since object-typed keys use native JSON in this file. Jonas should remove his wrapper and groups, then fully quit and reopen the app so that the configuration takes effect.